**Why would I open a stream on a Claude Managed Agents session before anything has been said? It feels backwards to listen first.**

Because the stream isn't a replay. It delivers only the events that occur after it opens, so anything that happens between your message and a late subscription never appears on it. In the TypeScript SDK, await the stream first and then send the `user.message` while the stream is live:

```typescript
const stream = await client.beta.sessions.events.stream(session.id);
await client.beta.sessions.events.send(session.id, {
  events: [{ type: "user.message", content: [{ type: "text", text: "Review the auth module" }] }],
});
```

After those two calls, read events with `for await (const event of stream)`. This ordering is known as stream-first.